**Prompt and request-config audit in a Claude cost-reduction search**

The audit is a review of an app's existing prompt, together with a check of its request parameters against the current Claude API surface. In an eval-driven search for lower cost at equal or better quality, it comes before any measurement that the team intends to keep. Dated prompt content and legacy request parameters corrupt every comparison that follows, so skipping the audit undermines later results. It costs little, needs to run only once, and takes noise out of all the steps after it.